Nothing in the prompt file has been edited for months, yet a veterinary clinic's appointment-message sorter started consuming noticeably more tokens per message the day it moved from Claude Haiku 4.5 to Claude Haiku 5.5. The developer suspects that some text is being sent twice.

The increase has a simpler explanation: the tokenizer, which splits text into the tokens that a model counts. Claude Haiku 5.5 uses the same newer tokenizer as Claude 4.7 and later models, and identical input text produces approximately 30 percent more tokens with it than on Claude Haiku 4.5. The exact increase depends on the content, so the sorter's own rise may land above or below that figure.

No duplicate needs to exist for the count to climb. The developer should recount the sorter's prompts on Claude Haiku 5.5, then revisit `max_tokens` and cost estimates.